**My verifier got back an empty proof from the Access Transparency consistency endpoint. Bug? Also unsure how to handle a saved checkpoint with zero entries.**

An empty proof is the defined response when `from` equals the latest checkpoint's tree size. In the transparency log (beta, Compliance API), `GET /v1/compliance/transparency_log/consistency?from={size}` proves that the latest signed checkpoint extends the one you hold, and with equal sizes the proof it returns is empty.

A held checkpoint of tree size 0 is a separate case that needs no request at all. Every log extends the empty log, so there is nothing to prove, and you adopt the latest checkpoint directly. Sending `from=0` returns `400`, since `from` must be at least 1.